**Download, encode, decode: filling the `data` field in Python**

The `data` field of a base64 image block in the Claude Messages API takes a string, while an image fetched from the web arrives as bytes. Anthropic's Python vision example bridges that gap in a single expression, shown here split across lines:

```python
import base64
import httpx2

image_url = "https://platform.claude.com/docs/images/vision-example.jpg"
raw_bytes = httpx2.get(image_url).content
encoded = base64.standard_b64encode(raw_bytes)
image_data = encoded.decode("utf-8")
```

Fetching relies on `httpx2.get` and its `.content` attribute, the string conversion relies on `.decode("utf-8")`, and the encoding step between them is `base64.standard_b64encode`.